**From interview to large-scale test: the stages of building a skill**

The `skill-creator` skill in Anthropic's skill-creator plugin (GitHub repository anthropics/claude-plugins-official) guides Claude through making a new skill with a user. Its stages run roughly in this order.

**Stage 1, purpose.** The first decision is what the skill should do and approximately how it should do it.

**Stage 2, interview and research.** Claude proactively asks about edge cases, input/output formats, example files, success criteria and dependencies. Test prompts wait until those points are settled. Claude checks the available MCPs as well, and where they would help with research it uses subagents in parallel if it can, or works inline otherwise. The aim is to arrive with context and reduce the user's burden.

**Stage 3, the draft.** The interview supplies the contents of SKILL.md, the file that defines the skill:

| Component | Contents |
|---|---|
| `name` | The skill identifier |
| `description` | When to trigger and what the skill does |
| `compatibility` | Required tools and dependencies (optional, rarely needed) |
| The rest of the skill | The remaining content |

**Stage 4, first tests.** A few test prompts are created and run on Claude with access to the skill.

**Stage 5, review.** Claude helps the user assess the results in qualitative and quantitative terms.

**Stage 6, rewrite and repeat.** The user's feedback shapes the next version, along with any glaring flaws revealed by the quantitative benchmarks. The loop continues until the outcome is satisfactory.

**Stage 7, scale.** The test set is expanded and the skill is tried again on the larger set.